The portfolio skill in the ip-legal plugin of Anthropic's claude-for-legal repository captures two kinds of owner when an asset is added with `/ip-legal:portfolio --add`. The record owner is the registered entity name, and the skill asks for it because it matters for §8 filings (US trademark Declarations of Use) and for assignments. The business owner is a separate item that identifies who the asset matters to, such as a product line or a brand manager.